The `transferTo(...)` call, chained after `body()` on an `HttpResponse`, writes a binary response to any `OutputStream`. `HttpResponse` is the Anthropic Java SDK type for Claude API responses that aren't necessarily parsed as JSON, such as the result of `client.files().download(params)`. In this example, the stream comes from `Files.newOutputStream(Paths.get(path))`, where `path` names a local file, and the response is opened in try-with-resources.

```java
try (HttpResponse response = client.files().download(params)) {
    response.body().transferTo(Files.newOutputStream(Paths.get(path)));
} catch (Exception e) {
    System.out.println("Something went wrong!");
    throw new RuntimeException(e);
}
```